**Async tools with the Go tool runner: supported?**

No. The beta tool runner (`BetaToolRunner`) in the Anthropic Go SDK, which normally runs Claude's tool use loop for you, doesn't support async tools. They need a manual loop that you write yourself, even though the runner is the recommended choice for most tool use.

The standard manual loop isn't the template to copy, either. That loop defines tools with `ToolParam`, checks `StopReason`, executes the tools and feeds `tool_result` blocks back to the model. A loop for async tools on the Claude API follows its own async-tools pattern, so build from that pattern specifically.